**I keep flipping between HubSpot and Claude all day. Am I right that the HubSpot integration only lets Claude look things up, so I'd still have to go back to HubSpot to change a record?**

No, it handles updates too. The HubSpot integration for Claude, listed in the Claude marketplace, lets you both search and update HubSpot records without leaving Claude. The record types it names are contacts, companies, deals, tickets and campaigns, and the listing adds "and more," so that list is not the full extent. Finding a company and then editing its record can both happen within Claude. Among its tools are `search_crm_objects` and `manage_crm_objects`.